**`output_tokens` on Claude Sonnet 5.5 gives me one combined number. Can I split out how much went to thinking?**

You can approximate it by subtraction. On Claude Sonnet 5.5, `response.usage.output_tokens` covers the full thinking plus the final answer, so estimating the answer's tokens leaves the thinking as the remainder. The Claude Cookbook does this in the Anthropic Python SDK by multiplying the word count of each `text` block by 1.3, summing the results and subtracting:

```python
final_answer_tokens = sum(
    len(block.text.split()) * 1.3  # Rough estimate
    for block in response.content
    if block.type == "text"
)
thinking_estimate = response.usage.output_tokens - int(final_answer_tokens)
```

Its run at effort `"xhigh"` reported 1595 output tokens and an answer of about 518, which left roughly 1077 for thinking. The figure rests on a word count, so treat it as a rough estimate, not an exact token count.